**Applying an organization's console settings while keeping API keys usable**

An administrator may want Claude Code to apply an Enterprise Admin Console organization's settings once a user has signed in, without shutting out API keys and tokens. The `forceLoginOrgUUID` setting does not fit that case, since continuing to allow keys and tokens is exactly where the newer option differs from it. That newer option is the managed setting `allowedAdminConsoleOrgUUIDs`, introduced in version 2.1.336 of Claude Code.